**Recipe: handling a refusal inside a message thread (Claude Messages API, Python)**

Suppose a support agent runs on `claude-opus-5-6` and sends the beta `thread` field itself (beta `message-threads-2026-08-12`). A message thread keeps the conversation on the server briefly, so later turns upload only new messages. One turn comes back with `stop_reason == "refusal"`. That thread should not be continued. Check for the refusal before you touch your own copy of the conversation:

```python
from anthropic.types.beta import BetaMessage, BetaMessageParam

history: list[BetaMessageParam] = []
previous_id: str | None = None

def finish_turn(new_messages: list[BetaMessageParam], reply: BetaMessage) -> BetaMessage:
    global previous_id
    if reply.stop_reason == "refusal":
        previous_id = None
        return reply
    history.extend(new_messages)
    history.append({"role": "assistant", "content": reply.content})
    previous_id = reply.id
    return reply
```

Both annotations come from `anthropic.types.beta`. `BetaMessageParam` describes stored and outgoing messages, and `BetaMessage` is what `client.beta.messages.create` returns.

The early `return` keeps the refused exchange out of `history`. Clearing `previous_id` leaves nothing to continue from, so the next turn carries the whole conversation. If threading is still enabled for this conversation, that request opens a new thread.

What goes into the next turn needs care. Drop the messages that were refused, or reword them. One obligation survives the refusal: if `history` ends with a `tool_use` block that has no answer yet, the next request still has to supply a `tool_result` for it, even when the refused messages were the ones carrying that result.

The last three statements before the final `return` run only for a reply that succeeded and was not refused. They store the new messages, store Claude's content as an assistant message, and keep `reply.id` for use as `previous_message_id` in the next continue request.